Nothing about slow outliers, no deadline and no stated target: when a request to speed up a Claude application has none of these, the `/claude-api latency-optimize` workflow does not make up a number to reach. It sets no target and looks at how long the middle request takes, the one with half of requests faster and half slower. That measure is the median, also labeled p50, and mentioning any of the three concerns changes the assumption.